Back from a trade show, the founder of a small software company half remembers a contact and a company name, but she has no record number for either. She wants to know whether Claude's connection to her sales data can search, or whether every tool expects an ID. Her company uses Salesloft, and the Salesloft integration on the Claude marketplace lists five search tools among its 14:

- `search_accounts`
- `search_conversations`
- `search_opportunities`
- `search_people`
- `search_users`

Going by their names, `search_people` matches the contact she is trying to recall and `search_accounts` matches the company. Each of the five subjects also has a tool whose name ends in `_by_id`: `account_by_id`, `conversation_by_id`, `opportunity_by_id`, `person_by_id` and `user_by_id`. The search tools come with the integration, which she adds through "Add to Claude" on the listing.